**How do I tell Claude a tool call isn't finished yet, and how do I close it?**

*Using async tools on the Claude Messages API. Do I need a special "done" status to end the call?*

No special value is needed. One field on the `tool_result` block decides it. A block with `status: "running"` is called a running result, and it keeps the call open. Any other `tool_result` block is a final result, and it ends the call.

For a build that takes minutes, send a running result to say that work is under way. When the build's output is available, send a `tool_result` block that isn't marked running. Watch the flip side too: a block sent without `status: "running"` ends the call even if your job is still busy.